**Allow "Automatically approve" mode**

**Allow "Automatically approve" mode** is a setting in **Organization settings > Capabilities** on Claude Team and Enterprise plans where **Chat** and **Cowork** are separate options. It controls whether members can use Cowork's Automatically approve mode, in which Claude keeps working without stopping to ask about each step. The setting is on by default; when it's off, the mode doesn't appear in members' selector. Members can switch modes within any session. Organizations that have enabled HIPAA should check Unified Claude Coverage for HIPAA customers.